**New to this: I'm building the approval screen for an MCP authorization server. How do I help users avoid approving a fake client?**

Show the client's hostname prominently. That is the phishing-prevention guidance in SEP-991, the Model Context Protocol proposal created 2025-07-07, for servers that accept OAuth Client ID Metadata Documents, where the client ID is an HTTPS URL pointing to a JSON description of the client. The proposal also suggests considering extra warnings when the domain is new, unknown or localhost. Localhost deserves care because an attacker can present a legitimate client's metadata URL and bind to the same localhost port, so the user still sees the correct client name.